**My second step needs the output of my first step. That rules out running the agents in parallel, doesn't it?**

Correct. Anthropic's "Building Effective AI Agents" guide advises avoiding parallel workflows, in which agents run simultaneously and independently, when agents need to build on each other's work or require cumulative context in a specific sequence. It gives two related reasons to stay away from the pattern as well. One is a task that requires a specific order of operations, or deterministic results that come from running in a defined sequence. The other is resource constraints, such as model quotas, that make parallel processing inefficient.